**My error handler lumps 400 and 404 together for Anthropic's transparency log inclusion endpoint. Do they actually mean different things?**

They do, so split them. `GET /v1/compliance/transparency_log/inclusion`, which returns proofs for Access Transparency events in the beta transparency log, takes a `leaf_index` giving the event's position.

A `400` means the request itself is malformed: `leaf_index` was left out, or it is not a non-negative integer. Values such as `-1` or `abc` fall here, and resending them will not help.

A `404` means the index is well formed, but the latest published checkpoint (the signed commitment to the log's current contents) does not cover that position. For an index read off an event the Activity Feed served, that state is temporary, and a retry after a short delay is appropriate.